An incognito chat is a temporary Claude conversation that isn't saved to the user's chat history or to Claude's memory, and it is also not used for training. Exclusion from training is one of several ways in which incognito chats differ from regular chats. It is separate from retention, since incognito chats are still retained for 30 days by default. Anthropic's Privacy Center has more information on the training point.